**Q: After I upload a photo to Canva I get a job ID back. That's the ID the template's image slot wants, right? I was going to skip waiting for the upload to finish.**

No, the slot needs the `asset.id`, not the `job_id`. The social-content-engine skill in Anthropic's small-business plugin describes this exact mistake: when the upload job isn't allowed to complete and its `job_id` goes into the autofill data, the design renders a placeholder landscape where the product photo should be. According to the skill, Canva does not error on an invalid image value, so the design looks finished. For that reason the skill tells Claude to verify that every image field has a confirmed `asset.id` before calling `POST /autofills`.